# Exercises with answers: sizing images for Claude's pixel coordinates (Python)

These exercises use Anthropic's reference helper, which returns the size the Claude API resizes an image to before padding.

```python
import math


def count_image_tokens(width: int, height: int) -> int:
    return math.ceil(width / 28) * math.ceil(height / 28)


def resized_size(width, height, max_edge=1568, max_tokens=1568):
    def fits(w, h):
        return (
            math.ceil(w / 28) * 28 <= max_edge
            and math.ceil(h / 28) * 28 <= max_edge
            and count_image_tokens(w, h) <= max_tokens
        )

    if fits(width, height):
        return (width, height)
    if height > width:
        resized_h, resized_w = resized_size(height, width, max_edge, max_tokens)
        return (resized_w, resized_h)

    aspect_ratio = width / height
    lo, hi = 1, width
    while lo + 1 < hi:
        mid = (lo + hi) // 2
        if fits(mid, max(round(mid / aspect_ratio), 1)):
            lo = mid
        else:
            hi = mid
    return (lo, max(round(lo / aspect_ratio), 1))
```

**1. Which condition does a 1075×1520 A4 scan fail under the defaults?**
The token condition. Both rounded-up sides are within 1568, but 39 × 55 = 2145 patches of 28×28 pixels exceed `max_tokens`. The binary search on the long edge yields `(924, 1307)`.

**2. What changes for a high-resolution-tier model?**
The defaults describe the standard tier, so after confirming the model's tier you pass `max_edge=2576, max_tokens=4784`. The scan fits, and the helper returns `(1075, 1520)` as given.

**3. Which Pillow call applies the standard-tier result?**
`image.resize(resized_size(*image.size))`.

**4. A colleague extends the 924×1307 file to 924×1316 before upload. Is that right?**
No. Padding is Claude's job, and it leaves the coordinate origin in place.

**5. You upload 924×1307, explicitly request pixel coordinates and receive `[231, 1000]`. Where is the point, and what is its normalized form?**
It sits at exactly that position in the uploaded file. Dividing by the uploaded dimensions gives 0.25 and about 0.765. Neither the original height 1520 nor the padded height 1316 is a valid divisor.